One shared settings file can serve deployments that differ in workspace, provided the file leaves `workspace_id` out. Each deployment then exports its own `ANTHROPIC_WORKSPACE_ID`, and the Anthropic SDK uses it to fill the gap for Workload Identity Federation. Had the file set `workspace_id` explicitly, the variable would not replace it. Environment variables complete omitted fields and never override explicit ones whenever the SDK has loaded such a file, which is called a configuration profile.